**The `result` field of a Message Batch result line**

`result` is the field on each Claude API Message Batch result line that reports how one request was processed. Its type is `MessageBatchResult`. If processing succeeded, it contains a Message output. If processing failed, it contains an error response. If processing was never attempted, it gives the reason, such as cancellation or expiration.